**Q: My telemetry destination in the Anthropic Terraform provider won't accept a header named `user_agent`. It has an underscore rather than a hyphen, so why is it being refused?**

A: Reserved names are rejected in the `headers_wo` argument of `anthropic_telemetry_destination`, and for that check `_` in a name counts as `-`. Your `user_agent` is therefore treated as `user-agent`, which is reserved.

Examples of reserved names are `host`, `cookie` and `user-agent`, along with names that start with `content-`, `proxy-`, `x-forwarded-` or `anthropic-`. The underscore rule applies to those prefixes too, so a name beginning with `anthropic_` is rejected as well. These are examples rather than a complete list of reserved names.